Suppose only 20% of an ongoing eDiscovery production has landed. A timeline built at that point reflects only the material that has arrived, since the quality of a chronology is capped by its sources. Claude is told to name this limitation for the user. The 20% figure is an example given by the /chronology skill, which lists guaranteeing completeness among the things it does not do. That skill is part of the litigation-legal plugin in Anthropic's GitHub repository anthropics/claude-for-legal.